**Q: Can I just zip my list of batch requests with the lines of the results file? First request in, first line out, right?**

No. The Claude API's Retrieve Message Batch results endpoint (`GET /v1/messages/batches/{message_batch_id}/results`) does not guarantee that results appear in the same order as the requests you submitted. Pairing by line position can attach an output to the wrong input. Match on `custom_id` instead: it is the ID you gave each request, and it appears on every line of the `.jsonl` results file. In Python, one approach is to index the saved results by that field:

```python
import json

results = {}
with open("results.jsonl") as f:
    for line in f:
        item = json.loads(line)
        results[item["custom_id"]] = item["result"]
```

Then look up each request's result by its `custom_id`.